An analyst named Wen inherits a Python report generator that was last updated in August 2025. It uses version 0.61.0 of the Anthropic Python SDK, and she wants to know how far she must upgrade to move it to a later model.

Three releases of the Anthropic Python SDK matter to her:

- Version 0.61.0 (2025-08-05) added `claude-opus-4-1-20250805`.
- Version 0.69.0 (2025-09-29) added support for Claude Sonnet 4.5.
- Version 0.75.0 (2025-11-24) added support for Claude Opus 4.5.

Her installed version introduced the Opus 4.1 identifier and predates the other two models. Claude Sonnet 4.5 calls for at least 0.69.0, and Claude Opus 4.5 for at least 0.75.0. Wen has a reason not to stay where she is: version 0.106.0 (2026-06-05) marked Claude Opus 4.1 as deprecated.